Customers of a home renovation planner chat with Claude over many turns, and the history keeps growing. The developer's C# workaround deletes the oldest turns by hand, and she wants the API to manage the conversation's context instead.

The Claude API has a beta feature for this called compaction. In the Anthropic C# SDK it goes through `client.Beta.Messages.Create`, with the beta name `compact-2026-01-12` in `Betas` and a `BetaCompact20260112Edit` in the context management edits. In SDK 13.1.0 the beta `MessageCreateParams` has no `Beta` prefix.

```csharp
using Anthropic.Models.Beta.Messages;

var betaParams = new MessageCreateParams
{
    Model = "claude-opus-5-6",
    MaxTokens = 16000,
    Betas = ["compact-2026-01-12"],
    ContextManagement = new BetaContextManagementConfig
    {
        Edits = [new BetaCompact20260112Edit()],
    },
    Messages = messages,
};
BetaMessage resp = await client.Beta.Messages.Create(betaParams);
```

The reply's `Content` can then include a `BetaCompactionBlock`.